The example design spec prompt for Claude Cowork tells Claude to turn a working folder of Slack exports, meeting notes and screenshots into one document:

```
Assemble everything in this folder into a single design spec. Structure it as problem, goals, constraints, proposed solution, open questions, and out of scope. Quote the source for any decision already made and flag anything contradictory.
```

It sets six sections in order, requests a quoted origin for each settled decision, and asks Claude to mark contradictions.